An IT helpdesk bot builds each request from four ingredients: a ticket search function, house rules, retrieved how-to articles and the chat itself. The developer wants each one saved for reuse separately.

Prompt caching in the Messages API offers four cache breakpoints, each set by placing `cache_control` on a block, and one request can use all four. They go on the last tool definition, the static instructions block in `system`, a separate block in `system` for the RAG (retrieved knowledge base) documents, and the text block of the final user message.

With the Python SDK:

```python
response = client.messages.create(
    model="claude-opus-5-6",
    max_tokens=1024,
    tools=[
        {
            "name": "search_tickets",
            "description": "Search past helpdesk tickets",
            "input_schema": {
                "type": "object",
                "properties": {"query": {"type": "string"}},
                "required": ["query"],
            },
            "cache_control": {"type": "ephemeral"},
        },
    ],
    system=[
        {
            "type": "text",
            "text": "...helpdesk rules",
            "cache_control": {"type": "ephemeral"},
        },
        {
            "type": "text",
            "text": "...retrieved how-to articles",
            "cache_control": {"type": "ephemeral"},
        },
    ],
    messages=[
        {
            "role": "user",
            "content": [
                {
                    "type": "text",
                    "text": "My VPN keeps dropping.",
                    "cache_control": {"type": "ephemeral"},
                }
            ],
        },
    ],
)
```